**I want to show a plugin's scan result in our admin dashboard after upload. I figured `content_scan` was a pass/fail boolean. Is it?**

It is an object. The example Plugin returned by the Plugins API's Create Plugin endpoint (`POST /v1/organizations/plugins`) shows three keys:

```json
"content_scan": {
  "assessment": "warn",
  "reason": "credential_exposure",
  "status": "completed"
}
```

The `status` is `processing` while a scan runs, `completed` when it ran to completion, and `errored` when it could not run or its outcome cannot be read. Once a scan of the version has completed, the object describes the newest completed scan, even while a later one runs. The Plugins API is for Claude Enterprise organizations only, not Claude Platform (Claude Console) organizations or those with HIPAA readiness enabled.